CLAUDE.md, the context file Claude Code reads when a session starts, is maintained with a simple working rule: when Claude makes a mistake twice, the correction goes into the file. For example, if Claude bumps a dependency version on two occasions and another team owns those versions, a line telling Claude not to bump them is added to CLAUDE.md.